**Hiding email and organization while streaming Claude Code**

When a Claude Code session is streamed or recorded, viewers see whatever the UI displays, which can include the email and the organization. Version 2.1.0 added a way to hide both of these from the UI on January 7, 2026. It takes the form of an environment variable named `IS_DEMO`.

```
IS_DEMO
```